Passing `claude-sonnet-5-6` as `model` fits a Microsoft Foundry deployment of Claude Sonnet 5.6 that kept its default name, since defaults match model IDs. Had the deployment been created in the Foundry portal as `my-claude-deployment`, requests would send `model="my-claude-deployment"`. Custom names let you run deployments with different rate limits, versions or configurations. Either way, Claude in Microsoft Foundry expects the deployment name in `model`, which is not necessarily the model ID.